**My multiagent session runs several subagents. Does each one have its own event feed, and how do I find them?**

Yes. In Claude Managed Agents (beta), each subagent in a multiagent session has its own event stream, called a session thread. Thread endpoints sit beneath the session, under `/v1/sessions/{session_id}/threads`.

To see which threads a session has, call the ListThreads operation:

```
GET /v1/sessions/{session_id}/threads
anthropic-beta: managed-agents-2026-04-01
```

The result is paginated, so a single response may not hold every thread. In the Python and TypeScript SDKs the method is `client.beta.sessions.threads.list`, and in Go it is `client.Beta.Sessions.Threads.List`. The SDKs set the beta header for you.